When a proposed AI use case reaches `/use-case-triage` in Anthropic's ai-governance-legal plugin, the first step is a comparison with the company's red lines, and a match is flagged as an automatic stop. Those red lines are the uses the user would halt at once, with no need for deliberation. They are gathered during setup by asking which use case counts as an automatic no, a prompt that the cold-start-interview skill in the claude-for-legal repository labels the red lines question.